**Replacing an MCP tunnel CA without running Helm (Claude Enterprise)**

*Tunnel deployed with Kustomize, no Helm release. CA replacement instructions are split into Helm and Docker Compose. Which do I use?*

Use the Helm steps. For a Claude Enterprise MCP tunnel, every install made with `kubectl apply` or Kustomize replaces its certificate authority (CA) through the procedure for a supplied server certificate, called "Replace the CA of your server certificate." The other two procedures, for a setup-created CA and for a CA you supplied with its key, aren't the ones for such an install.

The broader rule covers Argo CD as well as `kubectl apply` (Kustomize included): wherever no instructions exist for your specific tool, follow the Helm ones, unless a step says otherwise.